**`allowed_domains` and `blocked_domains` in Managed Agents**

`allowed_domains` and `blocked_domains` are the two domain lists that a `web_search` or `web_fetch` entry accepts in the `configs` of a Claude Managed Agents toolset (beta header `managed-agents-2026-04-01`). With `allowed_domains`, the tool can reach only the listed hosts. With `blocked_domains`, the listed hosts are never reachable. An entry takes one list or the other. The Java and PHP SDKs spell the fields `allowedDomains` and `blockedDomains`, while C# and Go use `AllowedDomains` and `BlockedDomains`.

```python
{"name": "web_search", "allowed_domains": ["arxiv.org"]}
```